**Forms from local servers in `managedMcpServers`**

A local (`stdio`) server in `managedMcpServers`, the list of MCP connectors that administrators deploy in Claude Desktop on 3P, can ask the user a question with a form while Claude calls one of its tools. This requires Claude Desktop 20.12914.0 or later. The first such call after the app starts still fails, and Claude is told to make the call again.